# Design Note: From Customer Feedback to a Prototype with Claude

**Goal.** Redesign the signup screen of our app and give the engineering team something that they can click through.

**Where the work starts.** We begin in Claude.ai, the primary way most people interact with Anthropic's assistant Claude, together with its associated mobile and desktop apps. It is ideal for conversations, writing assistance, research, analysis and creating files, which covers the early phase of this project.

**Research phase.** We upload our survey results and feedback documents. Claude helps make sense of complex information in uploaded documents, so we ask it to compile the findings, analyze the data for insights about where people give up, and suggest research angles that we have not explored.

**Prototype phase.** Claude Design turns ideas into working interfaces. It accepts three kinds of starting point:

- a description of what we want,
- a sketch, or
- a screenshot.

We have a screenshot of the current screen, so we start there and describe the changes that the research supports. Claude builds an interactive prototype, which we refine before handing it off to the team.

**Decision: where to prototype.** Claude Design works in two places: inside any conversation with Claude, and as a dedicated space at claude.ai/design. We choose to prototype inside the research conversation, so the findings and the design work stay in one place. The dedicated space remains an option for later design work that does not begin with research.